Preparing an Azure subscription to handle protected health information (PHI) with Claude in Microsoft Foundry involves a request to your Anthropic account team. What you ask that team for is the HIPAA configuration on the subscription. To learn what HIPAA readiness requires and which features fall under it, go to trust.anthropic.com/resources and read the HIPAA Implementation Guide.